Custom tools in Claude Managed Agents are dictionaries placed in the `tools` list of `client.beta.agents.create` (Python SDK). Each has `"type": "custom"`, a `name`, a `description` and an `input_schema` describing its arguments. Its `permission_policy` is a key on that same dictionary, at the top level. With the `auto` policy, a call can pause for your approval; when nobody is watching the run, the answer should be `deny`.

```python
{
    "type": "custom",
    "name": "run_tests",
    "description": "Run the test suite",
    "input_schema": {
        "type": "object",
        "properties": {
            "test_path": {"type": "string", "description": "Path to test file"}
        },
        "required": ["test_path"],
    },
    "permission_policy": {"type": "auto"},
}
```